**Worked example: an assignment gap in a French-law consulting agreement**

Suppose a company hires a consultant under an agreement governed by French law. The IP clause says the consultant "agrees to assign" the work product. There is no moral rights waiver and no further assurances clause. Here is how the `ip-clause-review` skill, part of the `ip-legal` plugin in Anthropic's claude-for-legal repository, directs Claude to treat it in a draft memo for attorney review.

*The verb.* The skill regards a bare "agrees to assign" as only a promise, which can need a second document to perfect. It looks for present-tense wording: "hereby assigns" or "hereby irrevocably assigns and agrees to assign".

*Moral rights.* The skill notes that EU member states, Canada and many other jurisdictions recognize moral rights, while the US recognizes a narrow version for visual art. With French governing law, a waiver or non-assertion covenant matters.

*Further assurances.* In such a clause the counterparty agrees to sign whatever else is needed to perfect the assignment later. This agreement lacks one.

*Severity.* The skill's scale lists an assignment gap in a document that should have one as 🔴 Critical, meaning don't sign without fixing. A missing moral rights waiver in a moral rights jurisdiction and missing further assurances are both listed as 🟠 High: push strongly, and escalate if the other side won't move.

*The write-up.* The finding goes under the heading "⚠️ ASSIGNMENT GAP". That block names the contract provision and the specific issue, states the risk, proposes a redline, and routes escalation to the approver named in the practice profile at `~/.claude/plugins/config/claude-for-legal/ip-legal/CLAUDE.md`. The risk it describes is that such gaps surface in M&A diligence years later, and that the counterparty or a successor may hold residual rights in work product the company thought it owned.